**Decision guide: semantic, lexical or hybrid search for RAG**

A retrieval-augmented generation (RAG) pipeline needs a way to pick the text chunks that are relevant to a user's question. The Claude Academy course "Claude with Amazon Bedrock" covers two search methods and a strategy that joins them.

| Method | How it searches | What it finds |
|---|---|---|
| Semantic search | Embeddings | Conceptually related content |
| Lexical search | Classic text search | Exact keyword matches |
| Hybrid search | Both in parallel, results merged | Both kinds of match, for better overall relevance |

**Is the goal to find content on the same idea as the question?** Semantic search does this. Its limit is that it focuses on meaning and not on exact text, so it can miss exact keyword matches and does not always return the best results when it runs alone.

**Does the question depend on a precise term, such as an incident ID?** Lexical search covers that need, and BM25 (Best Match 25) is the lexical algorithm that the course applies.

**Should the pipeline handle both kinds of question?** Use hybrid search. The same user question goes to the semantic system and the lexical system in parallel, and their results are then merged. A question such as "What happened with INC-2023-Q4-011?" would run through both before the merge.

Merging is the step that the course takes after the two systems work independently. The pipeline gains the semantic understanding of embeddings together with the precision of keyword matching, which makes its search more robust.